**Can one request show both our org-wide limits and a workspace's own overrides?**

Yes. Send the Claude API's List Workspace Rate Limits request with `include_inherited=true`:

```bash
curl "https://api.anthropic.com/v1/organizations/workspaces/$WORKSPACE_ID/rate_limits?include_inherited=true" \
    -H 'anthropic-version: 2026-10-21' \
    -H "Authorization: Bearer $ANTHROPIC_API_KEY"
```

The response then includes every group with organization-level limits that the workspace can see, even groups where the workspace has no override of its own. For each group you get the values inherited from the organization alongside any workspace overrides. Check the `source` field on each value to tell them apart: its `type` is `workspace` for an override and `organization` for an inherited value. Without the parameter, only overrides come back.